The "Privilege inheritance" notice appears near the top of the working chronology template in the chronology skill of Anthropic's claude-for-legal litigation-legal plugin. It says that the chronology derives from matter documents that may be attorney-client-privileged, work-product-protected, common-interest / joint-defense material, or a mix, and that it inherits their protection status. Distribution beyond the privilege circle, to business stakeholders outside the engagement, opposing counsel or a regulator, can waive protection over both the chronology and the underlying documents. The notice advises storing it with privileged matter material, marking it consistently with house privilege conventions, and making distribution decisions deliberately.